**Making the uv environment available in Jupyter**

For the notebooks to use the project's virtual environment, that environment gets registered as a Jupyter kernel. In Anthropic's Claude Agent SDK cookbook (the `claude_agent_sdk` directory of claude-cookbooks), this takes one command, which runs `ipykernel install` through uv with the `--user` flag:

```
uv run python -m ipykernel install --user --name="cc-sdk-tutorial" --display-name "Python (cc-sdk-tutorial)"
```

The `--display-name` value is "Python (cc-sdk-tutorial)", and the kernel itself is called `cc-sdk-tutorial`.